Leaked secrets, PII, and user-deletion requests share a problem in Claude Managed Agents memory stores (public beta): every mutation of a stored text file leaves an immutable snapshot, called a memory version, so the content also exists in history. The remedy works per version, identified by its `memver_...` ID, and preserves the actor and timestamps. For a secret, also delete the memory that holds it. The Python SDK call is `memory_versions.redact`:

```python
client.beta.memory_stores.memory_versions.redact(
    version_id, memory_store_id=store.id
)
```